Claude Tag doesn't require a Claude seat for every Slack user who works with Claude in channels. Its default lets anyone in the paired Slack workspace tag `@Claude` in a channel. An Owner can narrow that by restricting use to people in the Claude organization. On the Enterprise plan, the Owner can also limit it to specific roles. Claude Tag is available on Team and Enterprise plans.